**Flask app, Python SDK. Need a working signature check for Claude Managed Agents webhooks. What exception do I catch?**

Catch `standardwebhooks.WebhookVerificationError`. Install the extra with `pip install "anthropic[webhooks]"`, and set `ANTHROPIC_WEBHOOK_SIGNING_KEY` to the `whsec_` secret shown when the endpoint was created. Then pass the request body as text, plus the headers, to `unwrap()`:

```python
from flask import Flask, request
import anthropic
import standardwebhooks

client = anthropic.Anthropic()
app = Flask(__name__)


@app.route("/webhook", methods=["POST"])
def webhook():
    try:
        event = client.beta.webhooks.unwrap(
            request.get_data(as_text=True),
            headers=dict(request.headers),
        )
    except standardwebhooks.WebhookVerificationError:
        return "invalid signature", 400

    if event.data.type == "session.status_idled":
        print("session idled:", event.data.id)

    return "", 200
```

`unwrap()` raises when the signature is invalid or the payload is stale, meaning more than 5 minutes old, and the handler answers both with a 400. Managed Agents webhooks are in beta, and the helper sits under `client.beta`.